**Thread error codes: nothing generated, nothing altered**

`thread_not_found`, `thread_fingerprint_mismatch`, `thread_already_continued`, `thread_continue_in_flight` and `thread_unsupported_request` are the `error_code` values of message threads, a Claude Messages API beta (header `message-threads-2026-08-12`) that stores a conversation on the server. All five are raised before the model runs. The rejected request therefore uses no tokens, and the messages it carried aren't added to the stored conversation. Each code calls for its own fix, but none leaves a half-written turn behind to clean up.